Ticks that sit on their lines, labels that don't collide and true size on paper are the reasons an exact math figure is produced by a short Python script instead of hand-written HTML. Claude writes and runs the script each time, sizing in inches through `figsize` or at 96 px per inch in SVG, then reuses the finished figure wherever it recurs. Matplotlib is the choice when the sandbox has it, saving with `fig.savefig("figure.svg")` and `fig.savefig("figure.png")`, and standard-library SVG is the alternative. The method comes from `rendering/claude-artifact.md` in the `k12-lesson-plan-creation` skill of anthropics/k12-teacher-skills.